**Q: Which characters are legal in a tool name on the Claude API, and is there a convention once several services are involved?**

A user-defined tool's `name` has to match this regex:

```text
^[a-zA-Z0-9_-]{1,128}$
```

That allows letters, digits, underscores and hyphens, from 1 up to 128 characters. Spaces, dots and slashes fall outside the pattern.

For the convention, put the service at the front of the name whenever your tools span several services or resources. `github_list_prs` and `slack_send_message` show the style. This namespacing keeps tool selection unambiguous as your tool library grows, and it is especially important if you use tool search.